# Questions from an Owner planning fast mode costs in Claude Code

**Our developers keep several sessions open at once. Can I limit fast mode spending without banning it?**

Fast mode makes supported models respond faster in Claude Code and costs more per token. Organizations whose users run multiple concurrent sessions can control that cost by requiring an opt-in for each session:

```json
{
  "fastModePerSessionOptIn": true
}
```

**Who can roll that out to everyone?**

On a Team or Enterprise plan, Owners can. They deploy `fastModePerSessionOptIn` organization-wide through server-managed settings. Note that a managed key limits `/fast on` to interactive terminal sessions.

**If we change our minds, must everyone reconfigure fast mode?**

No. The setting doesn't wipe anything: each user's fast mode preference stays saved. After the key is removed, the default on the Anthropic API applies again, and fast mode persists across sessions on supported models.

**Can I budget on today's terms for Claude Opus 5?**

Treat them as provisional. For Claude Opus 5, fast mode is a research preview. Availability and pricing are subject to change, feedback may reshape the feature, and the underlying API configuration may evolve. Fast mode for Claude Fable 5.2 and Claude Opus 5.5 is available without that label.

**Where do we send problems or feedback about the Opus 5 preview?**

Report them through Anthropic support.